**Old Slack thread can't see the new AWS connection**

*Our admin connected an AWS role to Claude Tag an hour ago, and I've had a thread going with Claude since this morning. Do I need to abandon it and start over?*

You can stay in it. New threads in a channel where the connection applies pick it up on their own. In a thread that was already running, first ask Claude to use AWS. If Claude still can't, send this message in that same thread:

```text
@Claude !restart
```

Claude then continues from a fresh session that has your organization's current configuration, including the AWS role connection. This holds for agent sessions such as Slack channels; a personal session such as a direct message with `@Claude` can't use the role.